An automation consultant has collected weeks of recorded computer activity from an accounting firm, and the recordings jump among a mail program, a spreadsheet and a browser. He wants to know whether others who build agents from such material get stuck at the same point. Tsukumo Labs reported a matching problem. According to the description of its Code with Claude session, the company kept hitting one wall after six months of enterprise AI work in Japan. Tsukumo Labs turns opt-in desktop traces, meaning records of computer activity, into reviewed specs that run as Claude-powered agents. The hard part, the description says, was "segmenting noisy, cross-app activity into stable patterns." Segmenting means cutting the stream of activity into separate pieces, and cross-app means that the activity spans several applications. In Tsukumo Labs' account, the consultant's difficulty is the central one in that work.